**Reproducing a Claude Code API request exactly**

To let someone else reproduce one of your Claude Code API requests exactly, you can share a record that includes the request's system prompt, tools and parameters. Claude Code has kept those details for every API request since the 2.1.300 release on October 14, 2026. They are written to the local session transcript, and whether to share that transcript is your choice.